A release engineer supports two older versions of a desktop application while new work continues on the main line. Her senior developers hop between these versions comfortably, and she wonders whether an AI coding tool could ever do the same.

Anthropic's article on Skyline, the open source protein analysis software at the University of Washington's MacCoss Lab, addresses this. It states that engineers who are knowledgeable enough about a codebase can work across branches and time points, and that Claude, given sufficient context and direction, can do the same. The condition is the context and direction. Skyline's principal developer, Brendan MacLean, keeps the context he uses with Claude Code in a separate repository, pwiz-ai, because it grows at a different speed than the code and applies to all branches and time points. Keeping context in the same repository is a valid alternative if it is versioned, maintained and available when needed.